Every morning Hugo pasted the same notes about his mobile app's quirks into Claude Code. He also kept three checkouts of the repository side by side as git worktrees, one per branch, and worried that anything Claude picked up in one would be missing from the other two.

Auto-memory is the feature for this. Starting with Claude Code 2.1.59 (February 26, 2026), Claude automatically saved useful context to auto-memory, and users managed it with the `/memory` command. Two days later, version 2.1.63 (February 28, 2026) made project configs and auto memory shared across git worktrees of the same repository. Hugo's three checkouts belonged to one repository, so on 2.1.63 or later they drew on the same project configs and the same auto memory. To manage what had been saved, he typed `/memory`.